**Q: What sorts of things can an AI assistant actually hook into through the Model Context Protocol?**

Three kinds of external systems. With MCP (Model Context Protocol), AI applications such as Claude or ChatGPT can connect to:

1. **Data sources**, for example local files and databases.
2. **Tools**, for example search engines and calculators.
3. **Workflows**, for example specialized prompts.

These connections give the application two abilities: it can get at key information, and it can carry out tasks. A database connection supplies facts to work from, a calculator or search engine lets it do something, and a specialized prompt gives it a workflow to follow.